**Q: We hit "Scope not authorized" in our Zoom Team Chat app. If I add the scope in Marketplace, our users still have to authorize the app again, right?**

Right. In the Zoom plugin's Team Chat troubleshooting guide, from Anthropic's knowledge-work-plugins repository, "Scope not authorized" means that a required scope, a permission the app asks for, is missing from the app configuration. The guide's fix has three steps. Go to Zoom Marketplace → Your App → Scopes. Add the missing scope; the guide's example is `chat_message:write`. Then users must re-authorize the app, so adding the scope is not the last step.